`RequireTls` is one of five statements in the policy of a customer-held S3 bucket created by Anthropic's Enterprise Frontier Safeguards (EFS) CloudFormation template. It denies `s3:*` on the bucket and its objects, for any principal, under this condition:

```yaml
Condition:
  Bool:
    aws:SecureTransport: "false"
```

Three other statements are also denies: `NobodyHardDeletesSlabVersions`, `OnlyThisStacksAnthropicRoles` and `NoAnthropicRoleUnderAPath`. The remaining one, `S3DeliversInventoryReports`, is the policy's single allow.